**Architecture decision record: picking a Claude model for many tiny requests**

*Context.* Our tagging service sends about 2,500 short Claude Messages API calls per minute from a Start tier organization. Token volume is low, so requests per minute (RPM) matters more than input or output tokens per minute (ITPM, OTPM).

*Options.* Each cell is RPM / ITPM / OTPM.

| Tier | Group A | Group B |
| --- | --- | --- |
| Start | 4,000 / 2,000,000 / 400,000 | 1,000 / 2,000,000 / 400,000 |
| Build | 10,000 / 5,000,000 / 1,000,000 | 5,000 / 5,000,000 / 1,000,000 |
| Scale | 13,000 / 10,000,000 / 2,000,000 | 10,000 / 10,000,000 / 2,000,000 |

Group A numbers apply to three separate limit sets: Claude Opus 5.6 with Opus 5.5, Claude Sonnet 5.6 with Sonnet 5.5, and Claude Haiku 5.5. Group B numbers apply to five separate sets: Claude Opus 5, Claude Opus 4.x, Claude Sonnet 5, Claude Sonnet 4.6 and Claude Haiku 4.5. Opus 4.x is one shared set for Opus 4.8, 4.7, 4.6 and 4.5 (Opus 4.5 is deprecated on the Claude API).

*Decision.* Move from Claude Haiku 4.5 to Claude Haiku 5.5, whose 4,000 RPM covers our load.

*Rejected.*
- Alternating between Opus 4.8 and Opus 4.7 leaves us at 1,000 RPM. Models in one set pool their limits, along with any limit increase or workspace rate limit.
- Splitting calls between `inference_geo: "us"` and `inference_geo: "global"` adds nothing, because every `inference_geo` value draws on one pool.

*Consequences.* Ramp limits, which cap how fast token usage can grow, are tracked for each individual model, even inside a shared set. We will shift traffic to Haiku 5.5 gradually.